An executive assistant who handles the chief legal officer's calendar has been handed a list of state filing dates produced with Claude. She asks whether she can treat the dates as final.

Not until they are confirmed. The list came from the entity-compliance skill in the corporate-legal plugin of Anthropic's anthropics/claude-for-legal repository, and the deadlines in that skill's reference table reflect publicly available requirements as of the skill's build date. State filing requirements and due dates can change. The skill's warning is explicit: "Always confirm deadlines with your registered agent or directly with the relevant Secretary of State before relying on them for compliance purposes." So each date gets checked with one of those two before the company depends on it. The tracker file carries a similar disclaimer that its deadlines are reference only.